**Q: Our team has a set of standard templates saved in Lumin. Which tools in the Lumin plugin for Claude work with them?**

Four of the plugin's tools involve templates. The three template tools are `lumin_get_templates`, `lumin_get_template_details` and `lumin_generate_document_from_template`. A fourth, `lumin_send_signature_request_from_template`, sends a signature request from a template. All four names start with the `lumin_` prefix. They line up with what the plugin's Claude marketplace listing describes: Claude can generate documents from your Lumin templates, and the plugin is presented as useful for reusing standard templates without starting from scratch.